Pluto's Spend decision in the Claude Academy Claude Enterprise example combines five controls:

- an organization ceiling
- group caps sized to typical usage
- per-member overrides for the handful of Platform engineers running well above their group, added after the first usage review
- a mid-range default model
- a monthly review of spend caps and requests

The overrides are not set at launch; they wait until usage has been reviewed once.